At a retail company, matter files are scattered between a shared drive and old email threads, and the head of litigation is unsure whether new matters should wait for a conflicts check. Setting up the litigation-legal plugin from Anthropic's claude-for-legal repository puts both questions to her. In the in-house Landscape pillar, the `/cold-start-interview` skill tells Claude to ask where matter documents live, listing filesystem, Drive, SharePoint, Box, Gmail, CLM, DMS and eDiscovery. Claude is also told to ask for the default matter folder pattern and how documents get shared with outside counsel. A separate one-to-two-minute item covers conflicts clearance: how the team runs it, who does it, and whether it is a hard block on intake or runs in parallel with it.